A React Native app that joins a Zoom Video SDK session needs a signed Video SDK JWT, and the Zoom plugin for Claude assigns the signing to the backend. The app's job comes next: it builds the join config, puts the JWT in it, and passes that config to `zoom.joinSession`. The property that holds the JWT is named `token`. This arrangement comes from the session join pattern in the partner-built Zoom plugin in anthropics/knowledge-work-plugins, whose example reads:

```ts
await zoom.joinSession({
  sessionName: 'my-session',
  token: '<VIDEO_SDK_JWT>',
  userName: 'Mobile User',
  audioOptions: { connect: true, mute: false },
  videoOptions: { localVideoOn: true },
  sessionIdleTimeoutMins: 40,
});
```